**Administrator's checklist: rolling out Claude for Google Workspace**

Claude for Google Workspace is an add-on that lets Claude work inside Google Docs, Sheets, and Slides. This checklist reflects Anthropic's announcement of October 6, 2026.

1. **Confirm the plan.** The add-on was released in public beta on all paid plans, so check that the organization is on one.

2. **Choose the audience.** Admins have two deployment scopes. They can deploy the add-on to their domain, or they can limit it to selected groups.

3. **Deploy from Google's side.** Either kind of deployment is carried out in the Google Admin console.

4. **Treat the connectors as a separate item.** The same announcement introduced Google Docs, Sheets, and Slides connectors, which let users edit files from Claude. They were also in beta. For a Team or Enterprise plan, an Owner has to enable the connectors first.

5. **On Enterprise, note which controls carry over.** The Compliance API applies to the add-on, and so do customer-managed encryption keys and OpenTelemetry audit export. Anthropic ties these three to the Enterprise plan.

Steps 2 and 3 concern the add-on and belong to an admin working in the Google Admin console. Step 4 concerns the connectors and, on Team and Enterprise plans, belongs to an Owner.